A URL fetch from a Claude Managed Agents (beta) cloud sandbox with `unrestricted` networking may do more than read. On some sites, a request that only fetches a URL changes data. `unrestricted` is the mode that opens all internet hosts except those on a general safety blocklist, so the agent can encounter such sites. Whatever it does there is done on the developer's behalf: its actions can create accounts and records on a site, and they can violate that site's terms of service.